A developer who takes over as lead of a Claude Platform workspace can be moved to the `workspace_admin` role with one Admin API call. Watch the argument order in Python. Adding a member with `members.add` puts the `wrkspc_` ID first, but a role change puts the `user_` ID first and passes the workspace by keyword. Given Admin API credentials, the Anthropic Python SDK makes the change with `client.organization.workspaces.members.update`.

```python
import anthropic

client = anthropic.Anthropic()

member = client.organization.workspaces.members.update(
    "user_01WxYzAbCdEfGhJkMnPqRsTu",
    workspace_id="wrkspc_01JwQvzr7rXLA5AGx3HKfFUJ",
    workspace_role="workspace_admin",
)
print(f"workspace_role: {member.workspace_role}")
```